In the codebase of a veterinary appointment app, the function that measures prompt size has one Claude model name typed into it, while the config file that drives the actual replies names `claude-opus-5-6`. Nobody noticed the two drifting apart.

That mismatch matters, because token counts on the Claude API are model-specific. A request to the `count_tokens` endpoint (`POST /v1/messages/count_tokens`) should carry the very model ID that the inference request, the one producing the reply, will use. With replies running on `claude-opus-5-6`, the count has to be taken against `claude-opus-5-6` as well.

One shared constant keeps them aligned. Using the Anthropic Python SDK:

```python
from anthropic import Anthropic

MODEL = "claude-opus-5-6"  # also used for inference

client = Anthropic()
resp = client.messages.count_tokens(
    model=MODEL,
    messages=[{"role": "user", "content": "Book a checkup for my cat"}],
)
print(resp.input_tokens)
```